**Go-live checklist: a Docker Compose host with a bucket and a reverse proxy**

Use this list when self-hosted Claude Managed Agents runs on Docker Compose, a cloud bucket holds the file contents, and a reverse proxy receives client traffic first. On a self-hosted server the Files API is in preview. It lets clients upload an image or document once and refer to it by ID, and it stays off until the server has a file store.

**1. Give the server its own credential for the bucket.** A cloud host may already carry a role that grants storage access. Don't use that role for the bucket. Code running in an agent's session could take the host's role and reach every file, so pass the server a credential of its own.

**2. Keep the bucket exclusive.** Only this deployment should have access. A second server running on a copy of the database, such as staging, can delete your files.

**3. Prepare the proxy for heavy traffic on one route.** Uploads can be big, and they can take a long time to arrive. Configure `POST /v1/files` as follows:

| Proxy setting | Value |
| --- | --- |
| Request body size | Allow 500 MB |
| Request duration | Allow 50 minutes |
| Buffering | Off |
| Idle timeout | Longer than 10 minutes |

**4. Arrange backup and encryption.** Database backups leave out file contents, and the server doesn't encrypt them. Both jobs belong to the operator.

**5. Test through the proxy.** Send an upload along the path that clients use, with `self-hosted-files-2026-12-09` in the `anthropic-beta` header. The server answers an upload that lacks this beta with a `400` error.